Uploading through the Files API, with code execution to query the file, gave Claude Sonnet 5 a perfect score in Anthropic's CSV test: 25 of 25 aggregate questions correct, for $0.40. The reference answers were computed by pandas. With the same table pasted into the prompt, Claude Sonnet 5 got 7 of the 25 right and the run cost $5.01, about twelve times as much. Claude Opus 5 followed the same pattern. Prompt caching was not used in either approach.